# Azure subscriptions: failures before and after verification

Linking a Microsoft Azure subscription in Anthropic's Verification Portal can break at two points, and the handling of the Azure setup differs between them.

## Before access is verified

The symptom is "Couldn't verify access". When waiting a minute and clicking **Try again** hasn't worked, the likely causes printed under the message come first, and **Back to instructions** shows the setup again. One Azure cause remains if none of them fits: someone gave Anthropic's app the Reader role in a different way, such as in the Azure portal. That role assignment has to be deleted, and a subscription owner runs the second of the Verification Portal's two commands again.

## After access is verified

The portal can verify a subscription and still not link it. Access works in this case, so the Azure setup stays untouched. A company whose own customers use Claude through its product doesn't link again and contacts its account team. Other companies act on the message:

- **"No Claude usage found in Microsoft Foundry for this subscription"**: confirm that Claude is used in this subscription. With no Claude model deployed, deploy one and link again. With one deployed, contact the account team.
- **"Claude usage in this subscription is already linked somewhere else"**: link once more, and contact the account team if the message returns.
- **"This subscription couldn't be linked"**: send the subscription ID to the account team.